A museum's exhibit-text assistant condensed a long curatorial conversation into a server-written summary last week. Now the developer is moving the product to another Claude model with a rewritten prompt, and wonders whether the stored summary has to be regenerated.

It does not. On the Claude API, on-demand compaction (beta `compact-2026-09-04`) returns a signed `compaction` block that any model supporting the beta accepts, whatever `system` or `tools` a later request carries. Keep it first in `messages` and send the beta header with it.

Acceptance covers only the block. Thinking in the turns kept after it verifies only when the new model can read it, every compaction request since it was produced ran on a model with preserved thinking, and `system` and `tools` match the compaction request's (an unreferenced `defer_loading: true` tool excepted). The rewritten prompt can therefore invalidate that thinking.